The morning after a company reports, an analyst pulls the Street's average forecast from her data screen and wonders whether it may already reflect the results. The timeliness checks of the earnings-analysis skill in Anthropic's anthropics/financial-services repository say which numbers to use: consensus estimates must be pre-earnings, not post-earnings. She needs the consensus as it stood before the release. Two more checks complete the group. The report must be published within 24-48 hours of the earnings release, which sets her deadline. All data must come from the latest quarter, in line with the workflow's opening warning that training data is outdated and that using outdated earnings data is "the #1 mistake in earnings analysis." All three are verified in Step 15, before publishing.